Halfway through wiring up a note-taking browser tool, a TypeScript developer has two things in hand: a freshly created model API key from MongoDB Atlas and Voyage AI's official TypeScript client. He wants related notes to surface beside the one being edited, and he wonders whether the key is the only setting the client needs.

One more setting is required. To use the official TypeScript client with a model API key from Atlas, he sets the client's `environment` option to `https://ai.mongodb.com/v1`. The `ai.mongodb.com` host is where Atlas model API keys work, apart from keys scoped to a geography, which use that geography's endpoint.

Voyage AI comes into this project because Anthropic offers no embedding model, and Claude Platform's embeddings guide covers Voyage AI as one provider. An embedding is a numerical representation of text, and comparing two of them shows how close two notes are in meaning.